A research fellow new to study design has spent a week asking Claude what earlier trials measured and whom they enrolled, using the ClinicalTrials.gov connector, which gives Claude access to the NIH/NLM registry of more than 500,000 trials. Her notes are now full of precedent, and she wonders whether Claude offers anything else aimed at protocol work and where she could read about it.

There is a Clinical Trial Protocol skill for Claude. It has its own guide, titled "How to use the Clinical Trial Protocol skill with Claude". The Claude Academy tutorial "Using the ClinicalTrials.gov Connector in Claude" names that guide as the place to learn more, right after its examples on protocol design and endpoint benchmarking. Her next step is to open the guide by that title, while continuing to use the connector for registry searches.